Printing a line such as `user_01AbCdEfGh: 31402.5 of 50000` for each Claude Enterprise member takes a short Python loop. The line combines the user ID, the period-to-date spend and the limit, both in cents for USD, with `"unlimited"` standing in for a null `amount`.

```python
client = anthropic.Anthropic()

for row in client.beta.organization.spend_limits.effective.list(limit=20):
    if row.scope.type == "user":
        cap = row.amount or "unlimited"
        print(f"{row.scope.user_id}: {row.period_to_date_spend} of {cap}")
```

The SDK fetches further pages during iteration, so `limit=20` is the page size and not the total. The rows come from the Spend Limits API through the `beta` namespace method `client.beta.organization.spend_limits.effective.list`.